Once a year, a seed company regenerates its entire printed catalog, and the developer wants the text in a single response of around 200k tokens. The current script makes a regular call to Claude Sonnet 5.6.

That call cannot deliver it. On the synchronous Messages API, max output is 128K tokens for Claude Fable 5.2, Claude Opus 5.6, Claude Sonnet 5.6 and Claude Haiku 5.5.

The Message Batches API allows up to 300k output tokens with this beta header:

```
output-300k-2026-03-24
```

The supported models are Claude Haiku 5.5, Claude Sonnet 4.6, Claude Sonnet 5, Claude Sonnet 5.5, Claude Opus 4.6, Claude Opus 4.7, Claude Opus 4.8, Claude Opus 5 and Claude Opus 5.5. Claude Sonnet 5.6, Claude Opus 5.6 and Claude Fable 5.2 are not on that list, so the catalog job needs a listed model, a batch request and the header.